**What flows on the `subscriptions/listen` channel**

The `subscriptions/listen` channel, the long-lived notification stream defined in SEP-2575 (a Final Model Context Protocol proposal created 2025-06-18), carries notifications only. Requests never flow on it, in line with SEP-2260. Server-initiated requests use MRTR, the SEP-2322 mechanism that embeds server-to-client interactions inline within responses via `IncompleteResult`, and they are scoped to a specific client request. SEP-2575 is preserved as a historical record, and the current MCP specification is authoritative.